Someone at a biotech startup has been publishing the team's Claude add-on by hand and now wants the packaged zip in `dist/` pushed from a Python release script.

For a Claude Enterprise organization, the Plugins API does this through the Anthropic Python SDK. Open the archive in binary mode and pass it in `files`:

```python
client = anthropic.Anthropic()

with open("dist/sales-toolkit.zip", "rb") as archive:
    plugin = client.organization.plugins.create(
        files=[archive],
        release_notes="First release",
    )

print(f"id: {plugin.id}")
print(f"served_version_id: {plugin.served_version_id}")
```

The returned object carries `plugin.id` and `plugin.served_version_id`, the version that members are served. An Enterprise Admin API key with the `write:plugins` scope is required. One behavior deserves attention before the script runs unattended: the SDK can send a failed upload again by itself, so automated uploads need a plan for what happens when an attempt fails.